`PermissionResultAllow`, imported from `claude_agent_sdk.types` in the Python Claude Agent SDK, is what a `can_use_tool(tool_name, input_data, context)` callback returns to let a call proceed. For `AskUserQuestion`, Claude's clarifying-question tool, its `updated_input` carries the original questions plus the user's answers. For any other tool, passing `input_data` approves the call unchanged.

```python
from claude_agent_sdk.types import PermissionResultAllow


async def can_use_tool(tool_name, input_data, context):
    if tool_name == "AskUserQuestion":
        answers = {}  # fill with the user's selections
        return PermissionResultAllow(
            updated_input={
                "questions": input_data.get("questions", []),
                "answers": answers,
            }
        )
    return PermissionResultAllow(updated_input=input_data)
```